**How to turn on file copying for self-hosted Claude Managed Agents on Kubernetes**

File copying moves files in and out of a session's sandbox on a self-hosted Claude Managed Agents server, where the Files API is in preview. Attached files appear read-only under `/mnt/session/uploads`, and clients can download what the agent writes under `/mnt/session/outputs`. On Kubernetes, copying is a separate step from turning on the Files API.

Check your sandbox images first. Each one, including any that you built yourself, has to be built with the scripts and `ant` version from your release's archive. A new sandbox pod that uses an earlier image can't run any session.

Work from the top directory of the archive for the release that you're running:

1. Give `$REGISTRY`, `$TAG`, and `$PLATFORM` the values that you used for the other images.

2. Build and push the image for the copying container:

   ```bash
   docker buildx build --platform "$PLATFORM" -f kubernetes/filesync/Dockerfile -t "$REGISTRY/cma-filesync:$TAG" --push .
   ```

3. Open the sandbox values file for each environment and set `sandbox.files.enabled` to `true`. In the same file, make `sandbox.workspace.size` large enough for a session's attached files, its outputs, and its working directory.

4. Upgrade the sandbox chart once per environment. Substitute that environment's Helm release name, namespace, and values files, and include any `--set` options that it uses:

   ```bash
   helm upgrade cma kubernetes/chart --namespace cma -f cma-values.yaml --wait
   ```

5. Start a new session to use copying. A session that already has a sandbox won't get it.